A wine club's membership agent runs on Claude Opus 5, and a reviewer wants proof before merging a change that makes the model work less hard per reply. What counts as proof?

The setting is effort, and the Claude API skill's `hillclimb` command shows a usable standard. In Anthropic's first tau2-bench retail search, it kept `low` effort on Claude Opus 5 because accuracy, cost and mechanism all checked out together. Its status line read, in part:

```text
two runs held-out 42 and 46, mean 44.0 >= floor 43; cost mean $0.1187 <= gate $0.1208; mechanism confirmed (output tokens -34% with calls flat)
```

Held-out means the 57 tasks the search never read. The floor is the lowest acceptable pass count, and the gate is the highest acceptable cost per task. A three-run confirm after the search scored 77.8%, against 76.0% at default effort.